# Questions and answers on precision in write-spec PRDs

The write-spec skill belongs to the product-management plugin in Anthropic's knowledge-work-plugins repository and instructs Claude in writing product requirements documents (PRDs).

**What must accompany each requirement?**
Four things: a description of the expected behavior that is clear and unambiguous, acceptance criteria, notes on technical considerations or constraints, and flags for any dependency on another team or system.

**Can the Nice-to-Have (P1) tier collect every good idea?**
No. According to write-spec, P1 requirements should be things the team is confident it will build soon, and the tier should not become a wish list.

**Why document Future Considerations (P2) if nobody is building them?**
The skill describes P2 requirements as "architectural insurance". They steer design decisions in the present even though their construction is left for later.

**How specific should a success target be?**
Specific enough to include a number and a period. Write-spec contrasts "50% adoption within 30 days" with "high adoption" and prefers the former.

**Where should the numbers in a target come from?**
From comparable features, industry benchmarks or explicit hypotheses.

**Is one target per metric enough?**
The skill asks for two levels, a "success" threshold and a "stretch" target.

**What else does a target need?**
A defined measurement method, covering which tool, which query and which time window, along with a stated evaluation date such as 1 week, 1 month or 1 quarter after launch.